Copying a working line seemed safe to a developer at a concert-ticketing firm. Her Go code for stopping a bulk run of event blurbs used `x, err :=`, so she wrote the same shape for the call that enumerates past runs. It did not fit, and she wondered where a failure would surface.

In the Claude Go SDK, the two Message Batches API calls report errors differently. `client.Messages.Batches.Cancel` returns an `err` to check immediately. `client.Messages.Batches.ListAutoPaging` returns only an iterator, and its failure is read from `iter.Err()` after the loop finishes.

```go
_, err := client.Messages.Batches.Cancel(ctx, batch.ID, anthropic.MessageBatchCancelParams{})
if err != nil { // checked right after the call
    log.Fatal(err)
}

iter := client.Messages.Batches.ListAutoPaging(ctx, anthropic.MessageBatchListParams{Limit: anthropic.Int(20)})
for iter.Next() {
    fmt.Println(iter.Current().ID)
}
if err := iter.Err(); err != nil { // checked after iteration
    log.Fatal(err)
}
```